# How to have Claude write a Claude Code mod

A mod is a Claude Code plugin whose JavaScript or TypeScript code runs when events happen. These steps take you from a description to a loaded mod.

1. **Check your version.** Run `claude --version` in your shell. You need Claude Code v2.1.287 or later.

2. **Describe the mod.** In an interactive session, use your own words, for example `make a mod that shows the current git branch above the prompt`. Claude does the work with the built-in `plugin-authoring` skill. It can load that skill when you ask for a mod, or you can run `/plugin-authoring` at the Claude Code prompt to load it yourself.

3. **Approve the files.** The mod gets its own directory in the session's mods folder, which is `~/.claude/dev-mods/` followed by the session's ID. A full path looks like `~/.claude/dev-mods/3f2a9c1e-5b7d-4e8a-9c21-6d0f4b8a7e13/git-branch/`. That folder is a protected path, so in the `default` and `acceptEdits` permission modes you approve each file before Claude creates it.

4. **Answer the prompt about turning mods on, if it appears.** **Turn them on** enables hot reloading: the mods load at the end of the turn and reload after every turn that changes their code. The answer holds for the whole session, including after you resume it. **Not now** only postpones loading, because the mods load without asking the next time that session starts.

5. **Confirm that it loaded.** Run `/plugin` at the Claude Code prompt and press Tab until **Installed** is selected. The mod is listed on that tab, which is also where you can turn it off.

For the git branch example, the current branch name should now appear above the prompt box.